A product counsel at a toy company reads a draft that protects "all information of any kind whether or not marked as confidential." She thinks it sweeps in too much and wants a standard to point to.

That exact phrase is the example of overbroad wording that the triage-nda skill says to avoid. The skill belongs to the Legal plugin in Anthropic's knowledge-work-plugins repository, and one of its screening checks covers how a non-disclosure agreement defines confidential information.

The definition should have a reasonable scope and not be overbroad. It should define the standard exclusions, which the skill calls carveouts, such as public knowledge and independent development. It should also avoid problematic inclusions, meaning it should not define publicly available information or independently developed materials as confidential.

Running `/triage-nda` on the draft puts the definition through each of these tests.